After a website relaunch, a travel booking company's developer drafts a teardown routine: stop the work still running, remove each upload, clear what Claude remembers, then drop the workspace. The workspace is a Claude Enterprise project in the new projects experience, one ongoing conversation in which Claude coordinates work and starts a thread per task. Its `is_coordinated` field is `true`.

The Compliance API's Delete project endpoint covers those steps. For this kind of project it deletes the project with its remote sessions, its attachments, and the memory that Claude keeps for it. A session that is running stops.

After the call succeeds, the Compliance API stops returning what was deleted, and the stored content is then erased. Some content can remain, including some remote sessions, some scheduled tasks, and artifacts that the sessions published. The delete is permanent and needs `delete:compliance_user_data`.